**Running the self-hosted Agent Proxy in a network with a corporate egress proxy**

If outbound traffic in your network normally leaves through a corporate egress proxy, plan an exception for the machine that runs the self-hosted Agent Proxy (public beta) for your Claude Code sessions. That machine must reach the destinations of forwarded session requests and of OAuth 2.0 token requests directly, the Anthropic API among them. Pointing it at the corporate proxy with an environment variable won't redirect these requests, since they take no notice of `HTTPS_PROXY`.